An independent cloud consultant is preparing a slide for a logistics client that runs on AWS and wants to adopt Claude. He needs the menu of options before he can compare anything.

Four are laid out in Anthropic's on-demand webinar "Enterprise Transformation with Claude on AWS: Paths to Production":

1. Build on Claude Platform on AWS, the full Anthropic API with AWS handling billing and sign-in.
2. Build on Claude on Amazon Bedrock, where Claude is served by AWS and AWS stays the sole data processor.
3. Roll out Claude Enterprise in AWS Marketplace, the full product with seats and usage billed through AWS.
4. Deploy Claude Desktop on Amazon Bedrock, the desktop app pointed at the company's own Bedrock.

His slide gets four rows. The webinar offers several routes because, in its account, the choice depends on compliance needs, engineers' existing tools and how many people need access.